**The PR Steward switch on a Claude Tag bundle**

The **PR Steward** switch makes a Claude Tag bundle's credentials available to PR Steward, the feature that pushes fixes to pull requests. To set it:

1. Go to **Organization settings > Claude Tag**, select the **Bundles** tab, and open the bundle.
2. Under **Where it applies**, turn on the switch in the **PR Steward** row.
3. Click **Save changes**.

Its reach is wide. The switch covers every credential in the bundle, for every pull request that PR Steward works on in your Claude organization.